**Reviewing a PR and I see `{"type": "anthropic", "skill_id": "xlsx"}` with nothing else. Looks incomplete to me. Should I block it?**

The entry is complete. In the `skills` array of a Claude Managed Agents agent (a beta feature), `version` is an optional field, and omitting it means `latest`. The line in that PR therefore attaches the latest version of Anthropic's pre-built Excel skill, exactly as this one would:

```python
{"type": "anthropic", "skill_id": "xlsx", "version": "latest"}
```

A better review question is whether the team wants `latest` at all. If the agent should stay on one particular version of the skill, ask the author to set `version` to that specific version. Pinning is available for both skill types: pre-built Anthropic skills and custom skills uploaded to your workspace.